Pressing the left arrow key (`←`) while the prompt is empty backgrounds a Claude Code session that was started in the terminal and brings up agent view. This shortcut is on unless you change it. When agent view is available, the `/config` menu offers a row named **← opens agents**, which corresponds to the Boolean global config key `leftArrowOpensAgents` in `~/.claude.json`, whose default value is `true`.